Claude Chat, the turn-by-turn conversational way of using Claude, has three practical strengths. It starts instantly. It is available across the Claude apps, which covers the web, mobile and the desktop app. It also remembers the user from one conversation to the next through a feature called Memory. These traits are worth weighing when choosing between Chat and Claude Cowork, the mode for delegating a job.